Before a busy season, the owner of a small catering firm lists ten chores and is tempted to paste them all into an AI tool, then forward whatever comes out to his staff. Two skills from Claude Academy's AI Fluency for Small Businesses course apply, one at each end of the work. Delegation comes first and means deciding what is worth handing to AI in the first place, so he goes through the list and picks the chores that merit it. Diligence comes last and has three parts: verify, attribute and own the final product. For a supplier summary that AI helped draft, he checks its content, gives attribution, and takes ownership of the finished document that his staff receive.